**`mcp_types` and `mcp` in the Python MCP SDK**

`mcp_types` is the Python package that holds the types of the Model Context Protocol (MCP). It needs no separate installation, because it arrives along with `mcp`. A client program written with the Python MCP SDK (2.4.0 or higher in the "Build an MCP client" tutorial) draws on both packages: `Client`, `MCPError` and `StdioServerParameters` come from `mcp`, while protocol types such as `CallToolResult` and `TextContent` come from `mcp_types`.

```python
from mcp import Client, MCPError, StdioServerParameters
from mcp_types import CallToolResult, EmbeddedResource, ImageContent, Implementation, TextContent, TextResourceContents
```